The honest-limits language in Anthropic's binder-gauntlet skill, which designs and checks de novo miniprotein binders, includes one conditional caveat on binding evidence. It applies if a consensus rule was used to select designs. In that case the dossier wording is: "Because this rule was used for selection, it is part of the objective for the final set and no longer an independent check." The sentence is kept in `references/honest-limits.md` in the life-sciences repository.